Ongoing programmatic access to an organization's Claude records calls for more than a CSV file of events. The claude.ai audit log export delivers only that file, reaches back over a capped window, and cannot reach what is inside chats, files, or projects. For continuing automated work, the feature to standardize on is the Compliance API.